**A 503 on every request through a manually installed MCP tunnel**

Every request returns a 503 when cloudflared, the container that forwards tunnel traffic to the proxy, has no route. In the manual Docker Compose install of Claude Platform's research preview MCP tunnels, ingress rules are not pushed, so the destination has to be stated in cloudflared's own command. The reference `cloudflared` service does this while reading `TUNNEL_TOKEN` from the host environment:

```yaml
command: tunnel --no-autoupdate run --url http://localhost:8080
environment:
  - TUNNEL_TOKEN
```

The part that supplies the route is the `--url` flag.